**Why obvious timesheet errors still come to the owner**

Jun manages a family-owned print shop and is tired of questions about timesheets. He would like small errors, such as a forgotten clock-out, to be tidied up before he sees them.

The payroll-prep skill in Anthropic's small-business plugin is written to refuse that shortcut. An anomaly flag is a note that something in the hours or rates looks wrong, and the skill's rule for Claude is: "Flags go to the owner. They never get silently corrected."

The skill explains its reasoning with the case of a missed punch. That punch has a real answer, and only the employee and the owner know it. A plausible guess inserted in its place becomes a wrong paycheck that looks correct on the report. Jun will therefore see each flag and decide for himself what should be done about it.